Where a Threads audience is located and how it breaks down demographically can be read from aggregate data, when such data is available. Interpreting those aggregate breakdowns without exposing individual data is the job of one skill in the Claude marketplace plugin Threads Insights - Automations.app. The skill's name is `threads-audience-demographics`.